**Smart Recording and Meeting Summary are both enabled on our Zoom account now, so I assume I can skip adding the MCP scopes to my OAuth app. Is that right?**

No. The MCP OAuth setup guide in the partner-built Zoom plugin for Claude states that these AI Companion settings do not replace the OAuth scopes. Scopes are the granular permissions added to the Zoom app for the tools you want to use, such as `meeting:read:search` for `search_meetings` or `cloud_recording:read:content` for `get_recording_resource`. The two settings do a different job: they affect whether useful recap and transcript content exists for MCP retrieval. A Zoom MCP setup that follows the guide configures the scopes and also enables the features.